A due-diligence platform draws a new lane on its timeline each time its agent branches into parallel work. The developer labels every lane "helper", but analysts notice that some lanes are a different kind of activity.

In Claude Managed Agents, the `session.thread_created` event has three causes. A subagent thread was spawned in a multiagent session. An advisor consultation started, in which case the thread name is `anthropic.advisor`. Or a workflow run created a thread.

Two checks sort the lanes. The event's `workflow_run_id` holds the run's id when a workflow run created the thread, and it is `null` on any other thread. Among threads with a `null` value, the name `anthropic.advisor` identifies an advisor consultation, and the rest are subagent threads. Lanes that share a `workflow_run_id` can be grouped under that run.